**Briefing: credentials and authorization in the Zoom plugin's preflight runbook**

*Subject:* what the `general` skill's runbook (`skills/general/RUNBOOK.md`) in the Zoom plugin for Claude says about auth. The plugin is partner-built and lives in Anthropic's knowledge-work-plugins repository.

*Choosing the model.* OAuth is the mechanism by which an app is authorized, and the runbook names two models to choose between: User OAuth and Server-to-Server OAuth. The selection is to be validated before implementation begins.

*Recording permissions.* Scopes, the permissions an app requests, should be written down in each use-case, so that every use-case documents the scopes it requires.

*Storing secrets.* Credential storage stays on the server side. The only thing exposed to clients is short-lived tokens.

*Handling a failure.* If scope or auth failures show up while work is executing, the runbook directs a pause, followed by re-authorization with the correct app type and scopes. The fix therefore revisits both items settled earlier: which kind of app is in use and which permissions it holds.

*A caution on names.* The runbook warns that Zoom SDK and API names can drift by version. Before release, current names should be validated against the docs or the raw-docs, for which it lists two paths in the repository:

```
raw-docs/developers.zoom.us/docs/
raw-docs/marketplacefront.zoom.us/sdk/
```

It also calls for documenting fallback behavior, which describes what the integration does when API names or fields differ between versions.